**Where to check a Claude Enterprise feature's HIPAA status**

An administrator who needs to know whether a Claude Enterprise feature is covered by the Business Associate Agreement (BAA), or who needs implementation requirements and technical specifications, has one authoritative document to consult. Access must be requested, although approval is automatic when the requester's domain matches an existing customer account. The HIPAA setup flow also offers it as a direct download. That document is the Implementation Guide for HIPAA Entities on the Anthropic Trust Center.